In a long session, an agent may be unable to reproduce a plan it wrote earlier, and launching the same job again would only yield a different plan rather than the lost one. The plan is a dynamic workflow in Claude Managed Agents (beta), and no stream or endpoint returns it, which leaves the agent's context as the place it is printed from. The warning sign is a compaction of the primary thread's context, visible as the event `agent.thread_context_compacted`. After it, the workflow may be missing.